A team that lowers a Claude workspace's output tokens per minute should expect the old, higher value to keep governing requests for a while, because new workspace limits come into force within about an hour. The same wait applies when a limit is raised or an override is cleared. This timing belongs to the Rate Limits API call that sets workspace rate limits, `POST /v1/organizations/workspaces/{workspace_id}/rate_limits/{rate_limit_id}`, an Admin API endpoint. Claude Platform on AWS does not offer this way of setting workspace limits.